Bringing another workspace under an existing telemetry destination takes `POST /v1/organizations/telemetry_destinations/{destination_id}/workspaces/{workspace_id}` in the Claude Admin API. An admin might expect the Claude Console setting **Allow API keys to perform sensitive actions** to open this request to every key. It doesn't: creating, editing, and deleting OpenTelemetry destinations, along with changing the workspaces they cover, all remain closed to a Console Admin API key, which isn't owned by a user or service account.